"If you want a fourth, the first three aren't tight enough" is the logic behind limiting a business stakeholder's action checklist to three items. Two related rules keep a contract summary short: a close that would require a third paragraph gets folded into the checklist, and detail that pushes the text beyond 200 words is dropped because the review memo already holds it. All three limits come from the stakeholder-summary skill in the commercial-legal plugin of Anthropic's claude-for-legal GitHub repository.